**I just want Claude to make me a slide deck. Is ppt-template-creator the skill for that?**

No. The ppt-template-creator skill, part of the financial-analysis vertical plugin in Anthropic's anthropics/financial-services GitHub repository, produces skills, not presentations. You give it a PowerPoint template, and it builds a self-contained, reusable skill around that template, which can then generate presentations later. Its description says to use it "ONLY when a user wants to create a reusable skill from their template." For an actual presentation, the skill points you to the `pptx` skill. The deciding question is what you want at the end: a deck now calls for `pptx`, while a lasting way to build decks on your own template calls for ppt-template-creator.